Keeping a plant's daily page at one address requires different steps for creating it and for refreshing it. Creation means back-filling past days, publishing with `capabilities: {db: {}}` under the fixed title, sending the day records to the new URL with `batch`, saving the URL on the Open work page's `## Dashboards` line, and calling `open` so the person sees the dashboard. A refresh runs `read`, then `query` on `pulse_days`, then `set` for the day's record, calculates the trend in code from stored records, and republishes to the same `url`. Both paths belong to `morning-plant-pulse` in Claude for Manufacturing.